**Gaps on an open MCP event stream**

An open push stream can skip events partway through without closing. Under the MCP Events extension (SEP-3415, created 2026-10-05), the long-lived `events/stream` request stays in place and keeps delivering after a gap. The client finds out through a notification holding a fresh cursor (the opaque position the server reset to), the `truncated` flag and the subscription's identifier:

```
notifications/events/active {cursor:<fresh>, truncated:true, _meta.subscriptionId}
```

That message, `notifications/events/active`, arrives at the start of the stream and is repeated later whenever a gap appears.